# Worked Example: One Team's Fast-Mode Usage for March

An analyst at a Claude Enterprise organization maintains a report built on the legacy endpoint `GET /v1/organizations/analytics/usage_report`. The question is how many tokens the data team used in fast mode during March 2026, split by context-window pricing tier.

**Dates.** The analyst first writes `ending_at=2026-03-31T23:59:59Z`. The endpoint treats any `starting_at` or `ending_at` in the last second of a minute as the start of the following minute, so this means `2026-04-01T00:00:00Z`. Since `ending_at` is exclusive, that boundary includes all of March 31 and none of April. From `2026-03-01T00:00:00Z` the span is exactly 31 days, the longest range permitted. Omitting `ending_at` would give the same result once March is over, because the default is the earlier of now and `starting_at` + 31 days.

**Team.** The data team is an RBAC group, so its ID goes in `rbac_group_ids[]`, either in tagged form (`rbac_group_...`) or as a bare UUID. Matching follows membership on the UTC day of the usage. A person who joined on March 20 contributes nothing from March 5. Usage lacking group attribution never matches.

**Mode and tier.** `speeds[]` accepts `fast` or `standard`, and the analyst picks `fast`. The tiers are `0-200k` and `200k-1M`. Both are wanted as separate rows, so the request uses `group_by[]=context_window` and leaves the `context_windows[]` filter off.

```
GET /v1/organizations/analytics/usage_report?starting_at=2026-03-01T00:00:00Z&ending_at=2026-04-01T00:00:00Z&limit=31&rbac_group_ids[]=<group ID>&speeds[]=fast&group_by[]=context_window
```

A follow-up about regions could add `inference_geos[]` with `global`, `us` or `not_available`, the last matching rows where the region is unset. Alternatively, `group_by[]=inference_geo` breaks out a row per region.